**Worked example: reading the description of example-skill**

The skill example-skill, version 1.0.0, ships in the example-plugin of Anthropic's anthropics/claude-plugins-official repository as a reference template for the structure and format of Claude Code plugin skills. Its file is `plugins/example-plugin/skills/example-skill/SKILL.md`, and its own `description` field can be checked against the advice that the file gives.

The template calls `description` crucial because it tells Claude when to invoke the skill. Its recommended pattern reads:

```yaml
description: This skill should be used when the user asks to "specific phrase", "another phrase", mentions "keyword", or discusses topic-area.
```

It also names three things to include: specific trigger phrases that users might say, keywords that indicate relevance, and the topic areas that the skill covers.

Here is the description that example-skill carries:

```yaml
description: This skill should be used when the user asks to "demonstrate skills", "show skill format", "create a skill template", or discusses skill development patterns. Provides a reference template for creating Claude Code plugin skills.
```

The opening words match the pattern exactly. Three quoted phrases fill the slot for trigger phrases: "demonstrate skills", "show skill format" and "create a skill template". The topic area is skill development patterns. A second sentence then says what the skill provides.

Further down, the body of the file restates activation in broader terms. The skill applies when a request involves creating or understanding plugin skills, when the user needs a skill template or reference, or when skill development patterns come up.